Creating, fetching or modifying an environment through Anthropic's TypeScript SDK gives back a `BetaEnvironment`, whereas listing environments gives a `BetaEnvironmentsPageCursor`. Modification uses the POST verb on the environment's own path, and creation uses POST on the collection path. These beta operations are the `create`, `retrieve`, `update` and `list` methods of `client.beta.environments`.

```ts
// GET /v1/environments
client.beta.environments.list({ ...params })
// POST /v1/environments
client.beta.environments.create({ ...params })
// GET /v1/environments/{environment_id}
client.beta.environments.retrieve(environmentID, { ...params })
// POST /v1/environments/{environment_id}
client.beta.environments.update(environmentID, { ...params })
```